`client.beta.webhooks.unwrap()` verifies an incoming webhook payload in the Python SDK and returns the event. A webhook handler for self-hosted Claude Managed Agents workers (beta) passes it the decoded raw body and the request headers. When verification fails, the handler catches `standardwebhooks.WebhookVerificationError` and responds with 401. The `anthropic[webhooks]` extra installs `standardwebhooks`. Below, `client` is an `anthropic.AsyncAnthropic` instance.

```python
import standardwebhooks

async def handle(raw: bytes, headers: dict[str, str]) -> tuple[dict[str, str], int]:
    try:
        event = client.beta.webhooks.unwrap(raw.decode(), headers=headers)
    except standardwebhooks.WebhookVerificationError:
        return {"error": "signature verification failed"}, 401
    ...
```